A freelance developer named Tomasz is building an internal form for a client's IT desk. Staff will use it to look up one person's membership in an Anthropic Workspace, and he needs to decide which input boxes the form should have.

Two boxes cover the values that identify the lookup. Get Workspace Member, an endpoint in the beta organization part of the Claude API reference, takes two path parameters, and both are strings. The first, `workspace_id`, is the ID of the Workspace. The second, `user_id`, is the ID of the User.

Path parameters are values placed inside the URL itself, so Tomasz inserts the form's two values into the request path:

```
GET /v1/organizations/workspaces/{workspace_id}/members/{user_id}
```

The Workspace ID comes first, after `workspaces/`, and the User ID comes last, after `members/`.